**Q: I've run HR for years, and I assumed the Human Resources plugin for Claude stays away from pay questions. Correct?**

No, pay is within its stated scope. The plugin's listing in the Claude marketplace on claude.com names compensation analysis as one of the things you can use Human Resources for. The example prompt it gives is "Benchmark our senior engineer compensation against market data." That request asks for a comparison between what a company pays for one role, senior engineer, and market data. Compensation analysis is one of five areas of people operations in the listing's description of the plugin; the others are recruiting, onboarding, performance reviews and policy guidance.